**Q: Exact IAM statement for the Bedrock inference profile fix in riv2025-long-horizon-coding-agent-demo?**

LEARNINGS.md in Anthropic's archived repository anthropics/riv2025-long-horizon-coding-agent-demo proposes the statement below for `infrastructure/lib/claude-code-stack.ts`. It addresses the CDK-generated policy's `anthropic.*` pattern, which misses Bedrock cross-region inference profiles named `us.anthropic.*`. The statement allows `bedrock:InvokeModel` and `bedrock:InvokeModelWithResponseStream` on four resource ARNs: foundation models under `us.anthropic.*`, foundation models under `anthropic.*`, inference profiles in the deploying account (`${this.account}`), and all foundation models.

```typescript
new iam.PolicyStatement({
  effect: iam.Effect.ALLOW,
  actions: ['bedrock:InvokeModel', 'bedrock:InvokeModelWithResponseStream'],
  resources: [
    `arn:aws:bedrock:*::foundation-model/us.anthropic.*`,
    `arn:aws:bedrock:*::foundation-model/anthropic.*`,
    `arn:aws:bedrock:*:${this.account}:inference-profile/*`,
    `arn:aws:bedrock:*::foundation-model/*`,
  ],
})
```